**User-message `search_result` blocks remove the tool round trip**

`search_result` blocks placed straight in a user message let a Claude Messages API caller deliver retrieved text, each piece with a `source` and `title`, without defining a tool. With `citations.enabled` set to `true`, a model such as `claude-opus-5-6` returns the cited answer from that single request. Managed Agents offers no such placement: it accepts `search_result` blocks only in tool results, and its `agent.message` events don't include citations.